**Using Claude from Poland, Ukraine and surrounding countries**

A writer in Poland and an editor in Ukraine can both use Anthropic's assistant from where they live. People in Romania, Moldova, Slovakia, Hungary and Bulgaria have access too, and the Czech Republic is included under the name Czechia. The place to verify any of these is "Where can I access Claude?", the Claude Help Center article naming Claude's supported locations.